**My screen magnifier and Claude Code aren't getting along. Is there somewhere to tell Anthropic, or is that only for screen reader problems?**

Magnifier problems are welcome too. When anything in Claude Code fails to work with a screen reader, a magnifier, or a terminal, report it by opening an issue on the Claude Code issue tracker:

https://github.com/anthropics/claude-code/issues

Name your assistive technology in the issue's title. For you that means the magnifier; a screen reader user would put something like NVDA or VoiceOver there. In the body of the report, list your operating system, your terminal application, and the name and version of the assistive technology.